**Worked example: a support agent clears waiting WhatsApp chats from Claude**

Consider an agent on a support team, one of the two kinds of team (the other is sales) for which IniTech Software (TimelinesAI) intends its Business API Inbox for WhatsApp plugin. The plugin is listed in the Claude marketplace and allows a TimelinesAI WhatsApp Business API inbox to be managed from Claude. The scenario below is illustrative.

The agent begins by looking, from Claude, for the chats that need a reply. Suppose that three turn up.

The first chat contains a question that the agent can answer. A reply is prepared, and the agent reads it through before sending, because the plugin's listing warns that messages are real and should be checked first. Afterwards the agent closes the chat.

For the second chat, an approved template fits. The same check applies, so the agent reviews the message, sends the template and adds a label.

A colleague is better placed to handle the third chat. No message is sent here, and the agent assigns the chat.

Across the three chats the agent has used every action that the plugin offers after finding chats: reply, send approved templates, label, assign and close. The listing says that all actions run under the user's TimelinesAI permissions, so each step here ran under those of the agent.